Keeping up with an experimental Claude API feature and getting help when a live system misbehaves call for different destinations. A beta, enabled by name through the `anthropic-beta` header, may change in breaking ways with notice or be deprecated or removed, and news of updates to beta features appears in the Claude Platform release notes. A production issue goes to support instead, reachable at https://support.claude.com/.